A freight brokerage wants Claude to reach the shipment tracker on its internal network. Its platform engineer already runs an in-house system for signing certificates and asks whether the connection can trust certificates that her team makes.

MCP tunnels in Claude Enterprise support this through your own certificates. The tunnel stack, the software deployed on your side of the tunnel, includes a proxy that has a server certificate. With your own certificates, you create the certificate authority (CA) yourself. Creating the proxy's server certificate is optional.

That gives her two paths. She can create only the CA and let the stack's setup component issue and renew the server certificate. Or she can create the CA and also issue the server certificate, which makes renewal her team's job. On both paths, an Owner or Primary Owner adds the CA in claude.ai.